**Q: I log my hours in ClickUp, and I've heard that Claude's ClickUp plugin handles time tracking as well as tasks. Did I hear that correctly?**

You did. Time tracking is one of the abilities that the ClickUp plugin's listing in the Claude marketplace names, alongside working with tasks, documents and comments. Two of the plugin's 13 tools serve this purpose. The first, `getTimeEntries`, retrieves time entries, which are records of tracked time. The second, `createTimeEntry`, creates a new entry. As with the plugin's other features, you track time through natural language commands.